A cardiology fellow has heard that heart doctors at one Texas institution begin with a list of patients already sorted by software. He wants to know what they actually see on the screen.

At the Sealy Heart and Vascular Institute of the University of Texas Medical Branch (UTMB), cardiologists log into Qualified Health's platform, which was built with Claude Sonnet 4.5. According to Anthropic's case study, they see a census, or list, of patients who have been pre-screened by AI and who have opportunities for more optimized management in areas like heart failure and valvular disease. The system then brings forward relevant medical and historical context, balanced with evidence-based appropriateness criteria. This highlights patients who might otherwise go unnoticed but would benefit from improved management. The chart details it extracts and synthesizes would be impossible to compile manually across a patient population.